**`pause_turn` responses in the thread helper**

A `pause_turn` response can be picked up again through the SDK thread helper, the client-side object that manages message threads (beta, header `message-threads-2026-08-12`) for Claude's Messages API. Call the helper's send method and pass no messages. The method is `send()`, spelled `Send()` in Go and C# and `send_message()` in Ruby. The same empty call has a second use: it resends an interrupted turn after a stream ends partway through a response.